`"cache_control": {"type": "ephemeral"}` goes on the final object of the `tools` array in a Claude API request. It sets a prompt caching breakpoint, and all definitions from the first tool through the marked one are cached as the tool-definitions prefix. In this JSON, the marker on `get_time` also covers `get_weather`:

```json
{
  "tools": [
    {
      "name": "get_weather",
      "description": "Get the current weather in a given location",
      "input_schema": {
        "type": "object",
        "properties": { "location": { "type": "string" } },
        "required": ["location"]
      }
    },
    {
      "name": "get_time",
      "description": "Get the current time in a given time zone",
      "input_schema": {
        "type": "object",
        "properties": { "timezone": { "type": "string" } },
        "required": ["timezone"]
      },
      "cache_control": { "type": "ephemeral" }
    }
  ]
}
```